**Skills vanished when starting from the repository root**

Kwame develops several Claude Code plugins in one repository. He starts Claude Code at the top of the repository and loads a plugin from a subfolder with `--plugin-dir`. That subfolder has its own `.claude/skills` folder holding helpers he uses while working on the plugin. After an update, those helpers no longer appeared.

Claude Code 2.1.325 (November 13, 2026) changed nested skill loading: `.claude/skills` folders in `--plugin-dir` plugins stopped loading from a session started above them. Kwame's session begins at the repository root, which sits above the plugin, so the folder is left out.

The fix is to start Claude Code in the plugin folder instead. Launched from there, the session loads the skills in that plugin's `.claude/skills` folder.